**We have dozens of Square clients, some with several shops. I'm guessing we'd need a separate Numbers Game login for each client to use the Square plugin in Claude?**

No, one login is enough. The Numbers Game – Square plugin, which the Claude marketplace lists as NumbersGame MCP Square, is built for accounting firms with many clients, and a single Numbers Game login covers every client that the firm connects. Within that login, each Square location is kept separate. Monthly sales follow the same split, since the plugin books a summary journal per location. The firm needs a Numbers Game account with the Square connector switched on, and a Square account connected to a company.